L'Oréal's multi-agent conversational analytics architecture helps mitigate potential accuracy issues, according to the Claude case study on the company. Specific types of queries are routed to purpose-built agents, while Claude manages the overall workflow and synthesizes the results. Thomas Menard, Head of Agentic Platform and LAB at L'Oréal, explained: "Risk of hallucination has been tracked by the team and mitigated."